The Meeting SDK Signature Playbook, a reference in the partner-built Zoom plugin for Claude, draws a firm line between credential types. Zoom REST API OAuth tokens and Zoom Marketplace JWT app-type tokens are **not** Meeting SDK signatures. If a developer is mixing either kind of token into Meeting SDK work, the playbook tells Claude to stop and clarify the difference.